Model IDs like `claude-sonnet-5-6`, `claude-opus-5-6`, `claude-haiku-4-5-20251001`, `claude-haiku-5-5`, `claude-mythos-5-2` and `claude-fable-5-2` are all supported for one beta feature, which covers the Sonnet, Opus, Haiku, Mythos and Fable families. It is in beta on Claude Models on Google Cloud (Anthropic managed), on Claude Platform on AWS, and on the Claude API. That feature is Claude Managed Agents, and its beta header is `managed-agents-2026-04-01`.